**Reviewing a pull request that bumps Anthropic's Terraform provider. What should I hunt for in our config?**

Look for strings used where the provider now has objects. The provider release reported on December 15, 2026 included breaking changes: some arguments and attributes became objects. Two patterns break, in very different ways. Setting one of them as a string stops `terraform plan`, so you will notice it right away. Comparing one with a string gives no error at all, and it can make Terraform change, destroy, or create resources. The comparisons therefore need a manual review. The [provider's changelog](https://github.com/anthropics/terraform-provider-anthropic/blob/main/CHANGELOG.md) has the full list of affected arguments and attributes, along with the steps to take.